A sales manager at a growing hardware supplier watches her team spend another day typing replies about opening times and prices. The large automation suites she priced were beyond her budget, and the simple tool she bought last year already falls behind.

The Claude Platform case study on Vambe, a Chilean conversational AI startup, describes this as the problem Vambe set out to solve. For mid-sized businesses across Latin America, it says, top-tier enterprise automation tools are too expensive and complex, while basic software cannot keep pace with growth. Sales teams spend entire days on repetitive questions such as "What are your hours?", "Do you have this in stock?" and "How much does it cost?" instead of closing deals. Vambe's answer was a platform that qualifies leads, schedules appointments and completes transactions directly within messaging apps.